**What counts as "silence" for Claude Code's byte-level watchdog, and how long until it fires?**

Silence here means that no bytes at all arrive on the wire. SSE keep-alive pings count as bytes, so this watchdog aborts a stream only when even those are absent.

The default timeout depends on how Claude Code connects:

- **180 seconds** on the direct Anthropic API.
- **300 seconds** on Claude Platform on AWS, on Amazon Bedrock, in a Claude apps gateway session, and through a custom `ANTHROPIC_BASE_URL`.

On Amazon Bedrock the watchdog is opt-in, enabled with `CLAUDE_ENABLE_BYTE_WATCHDOG_BEDROCK=1`. Note that pointing Claude Code at a custom base URL lengthens the default from three minutes to five.